A total of 425 API tools were packaged into one Claude Code plugin, according to the headline figures in Anthropic's Q&A with Twilio's Michael Carpenter. The plugin exists, by Carpenter's account, so that any developer using Claude Code with Twilio can draw on hundreds of hours of accumulated Twilio knowledge and on everything his development system has learned. That system, whose output the plugin is, goes by the name Feature Factory.